**If a KMS key's waiting period runs out, can support still bring the key back?**

*I assumed deletion was reversible somehow. This key encrypts the Amazon S3 bucket we use as customer-owned storage for Enterprise Frontier Safeguards (EFS).*

It can only be reversed before the deadline. Whoever schedules the deletion chooses a waiting period of 7 to 30 days. When that period ends, AWS KMS deletes the key, and nobody can read what it encrypted.

Inside the window, the repair for an EFS (beta) bucket has two parts:

1. Cancel the scheduled deletion.
2. Enable the key.

Don't stop after the first step. AWS leaves the key disabled after a cancellation, and with a disabled key, reads from and writes to the bucket start to fail.